# Setup walkthrough: placing Claude in four spots on an iPhone

Marco has Claude for iOS on an iPhone with Face ID and wants Claude close at hand. He uses two features available on iOS 18 and above: the Claude widget, which has chat, microphone and camera buttons, and the "Analyze Photo with Claude" control, which sends images to Claude for analysis.

**Home Screen.** Marco touches and holds an empty area until the apps jiggle (holding a widget works too). He taps Edit in the upper-left corner, then Add Widget. After searching for and selecting Claude, he taps Add Widget again and finishes with Done.

**Today View.** A swipe right from the Home Screen brings him there, and a swipe right from the Lock Screen would do the same. He repeats the Home Screen steps to add the widget.

**Control Center.** Because his phone has Face ID, he swipes down from the top-right corner. On an iPhone with a Home button, he would swipe up from the bottom. He taps the plus sign at the top left, taps "Add a Control," and chooses "Analyze Photo with Claude" in the controls gallery. Then he drags it to the position he likes.

**Lock Screen.** He touches and holds the Lock Screen, taps "Customize," and selects the lock screen to change. Using the minus sign, he removes one of the controls at the bottom. The plus sign then opens the controls gallery, where he selects "Analyze Photo with Claude" and saves with "Done."

The two features go to different places: the widget belongs on the Home Screen or in Today View, and the control belongs in Control Center or on the Lock Screen.